The picker in the top-right of Claude Desktop's configuration window creates, duplicates, and switches between named configurations, several of which the window can hold. **Apply Changes** and **Export** act on whichever configuration is selected. This lets an organization maintain distinct profiles for different populations, for example a permissive one for an engineering pilot group and a restricted one for the broader rollout. In the MDM, scope each exported profile to its matching device or user group.